# How to update, roll back, or withdraw a plugin in `org-plugins/`

These steps apply to Claude Desktop on 3P when plugins are distributed through `org-plugins/`, the system-wide directory where each subfolder is one plugin. Make the changes on each device with your MDM or software-distribution tool.

## Ship a new version

1. Replace the plugin's files with the new ones.
2. Open `version.json` in the plugin's folder and change the `version` string, for example:

```json
{"version": "1.2.3"}
```

3. Wait for users to relaunch. Each user receives the change the next time they launch Claude Desktop.

A plugin that has no `version.json` is tracked differently: Claude Desktop looks at the modification time of the plugin's folder in place of a version string.

## Go back to an earlier version

Rolling back uses the same procedure. Restore the older files and set `version` to the older string. The number doesn't need to go up, because Claude Desktop delivers the change at the next launch even when the new version is lower than the one before it.

## Withdraw a plugin

Delete the plugin's folder from `org-plugins/`. The result for users depends on their Claude Desktop version:

* **1.46388.1 or later:** each user's copy is unregistered at the next sync, which runs at launch or when a session starts.
* **Earlier than 1.46388.1:** the user's copy remains installed after the folder is gone.